A sports-recap generator on `claude-opus-5-6` keeps a lookup table of beta headers per model. After a refusal it looks up the backup model's list, and the retry stops qualifying for its discount.

That discount is fallback credit (beta), which lets a refused request move to another model without paying to cache the conversation twice. Redeeming its token requires the same betas on both requests, so the table can't add or drop any because of the model. The exemptions are few:

- `server-side-fallback` and `fallback-credit` betas can differ, but the retry still needs one of them.
- `fast-mode-2026-02-01` is exempt on the Claude API. On Claude Models on Google Cloud (Google managed), the retry must leave it out.
- `thinking-binding-controls-2026-08-01` is exempt, except on Claude Models on Google Cloud (Google managed) and Amazon Bedrock.

Every other beta is copied from the refused request.